**An approval callback that does not fire**

A freelance developer named Idris wrote an approval handler for his client's file-editing agent in the Claude Agent SDK for TypeScript. It should log each request and ask for confirmation, yet some tool calls go through without his handler running. He spent an afternoon adding print statements to it.

The cause was elsewhere in his configuration. His handler is the `canUseTool` callback, which receives permission prompts for tool calls, and he had also set `allowedTools`. Both `allowedTools` and `bypassPermissions` shadow the `canUseTool` callback.

Version 0.3.198 added a runtime warning for this case: it appears when `canUseTool` is configured alongside `allowedTools` or `bypassPermissions`. The release added only the warning, so the shadowing remains. After upgrading, Idris sees the message when his agent runs, and he reviews those two settings for anything that his callback is supposed to decide.